The dependency map in the Claude Code Migration Kit comes from `scripts/depmap_*.py|.mjs` together with `prompts/01`. It is a deterministic script rather than a matter of agent judgment. The map orders the migration work and finds dependency cycles at two levels: file granularity and the target language's package granularity. The kit's README cites Bun's port as the cautionary case, since it had a clean file graph and still hit about 16K compile errors from package-level cycles nobody had checked.